A marketing coordinator at a regional credit union needs a flyer for a savings campaign. Her worry is that anything generated quickly will use the wrong green and a typeface the company dropped years ago.

Claude can produce the flyer in the company's look, provided it gets two things. First, she tells Claude which materials she needs, in this case the flyer and a matching business card for branch staff. Second, she uploads the brand or style guidelines, for example the company's style guide as a PDF. Those guidelines are the required context: they are what allows Claude to match the exact visual identity, meaning typography, colors, spacing and overall aesthetic. In her prompt she can point to the file directly, with a line such as "Follow the typography, colors, and spacing exactly."